A developer new to Claude Managed Agents (beta) begins by describing the agent itself: which model it runs, what its system prompt says, and which tools, MCP servers and skills it has. None of these five settings sits inside a wrapper object. They are the top-level fields `model`, `system`, `tools`, `mcp_servers` and `skills`, and they share that level with `name`, `description`, `multiagent` and `metadata`. The request that carries all nine fields is CreateAgent.